# Worked example: drafting the ask for an uncapped-liability clause

A lawyer using the commercial-legal plugin from Anthropic's claude-for-legal repository invokes the escalation-flagger skill:

```
/commercial-legal:escalation-flagger
The Acme MSA has uncapped liability — who approves and what do I say?
```

Once an approver is identified, the skill has Claude fill in this template:

```markdown
**Escalating to:** [name]
**Via:** [Slack #channel / email / meeting — per `~/.claude/plugins/config/claude-for-legal/commercial-legal/CLAUDE.md`]
**Urgency:** [deadline if there is one]

---

Hey [name] —

Need your call on the [Counterparty] [agreement type]. [One sentence on deal context.]

**The issue:** [Plain English, one paragraph. What they want, why it's outside
our standard, what the risk actually is.]

**What the contract says:**
> "[exact quote]"

**What our playbook says:** [quote from `~/.claude/plugins/config/claude-for-legal/commercial-legal/CLAUDE.md`]

**Options:**
1. **Accept** — [one line on why this might be okay]
2. **Push back with:** "[proposed counter-language]" — [one line on likely counterparty reaction]
3. **Walk** — [one line on whether that's realistic given the business context]

**My recommendation:** [which option and why, briefly]

**Need a decision by:** [date, if there is a deadline]

[Link to full review memo]
```

For Acme, the contract quote would be the liability clause word for word, and the playbook quote would come from the team's practice profile, the CLAUDE.md file named in the template. Both appear in the message because the skill's standard is that the approver can decide without opening the contract.

Each of the three options carries one line of support. Accepting gets a line on why that might be okay. Pushing back comes with proposed counter-language and Acme's likely reaction. Walking away gets a line on whether that is realistic in the business context.

The draft recommends one option, but the skill approves nothing and does not choose among the three; the approver decides. Nor does the skill send the message. The lawyer reads the draft and sends it.